The Message Batches API keeps a batch's results retrievable for 29 days, and the period is counted from the batch's creation. This Claude API feature processes Messages API requests asynchronously, so the answers are collected after submission. In the Anthropic Java SDK, collecting them means calling `client.messages().batches().resultsStreaming(batch.id())` inside that 29-day period.